**Runbook: bringing back a deleted memory**

Use this procedure when a memory was removed from a Claude Managed Agents memory store (beta) by mistake, for example by a cleanup job running this Python SDK call on the wrong entry:

```python
client.beta.memory_stores.memories.delete(
    mem.id,
    memory_store_id=store.id,
)
```

**Why recovery is possible.** A memory version is an immutable snapshot written on every change. Versions are the property of the store, so a delete leaves them intact and the audit trail continues to cover the removed memory.

**Time limit.** A version is retained for 30 days after it is written. Recent versions of a *live* memory are always kept whatever their age, which lets seldom-edited memories hold older history, but a deleted memory is no longer live. Recovery depends on the wanted version still being retained, so start promptly.

**1. Find the version.** The store's history lists newest first.

```python
versions = client.beta.memory_stores.memory_versions.list(store.id)
for version in versions:
    print(f"{version.id}: {version.operation}")
```

**2. Fetch its content,** with `version_id` set to the ID you chose.

```python
version = client.beta.memory_stores.memory_versions.retrieve(
    version_id,
    memory_store_id=store.id,
)
```

**3. Write it back.** The API has no dedicated restore endpoint. Since the parent memory is gone, use create (`POST /v1/memory_stores/{memory_store_id}/memories`), which places a memory at the `path` you give it:

```python
mem = client.beta.memory_stores.memories.create(
    store.id,
    path="/preferences/formatting.md",
    content=version.content,
)
```

**Variation.** When the memory still exists and merely holds bad text, step 3 changes: send `version.content` through update (`POST /v1/memory_stores/{memory_store_id}/memories/{memory_id}`).